A warehouse operations agent has 60 actions, from printing labels to reassigning pickers, and the developer wants all of them defined with strict tool use, which enforces each tool's schema. On Claude Sonnet 5.5 he couldn't fit them into one request, so he wrote a pre-filter that guesses which handful to send each time.

The ceiling he hit is a schema complexity limit. Claude Sonnet 5.5 allows 20 strict tools in a request. Claude Sonnet 5.6 has higher schema complexity limits and allows 256 strict tools per request, so all 60 fit under that count and the pre-filter is no longer needed for it.

One check comes with the move. Under strict tool use, Claude Sonnet 5.6 returns a 400 error for most keywords outside JSON Schema, such as `nullable`, so those must be removed or replaced in the tool schemas.